A long agent transcript can outgrow the advisor model's context window, and the Claude API's beta advisor tool then reports `prompt_too_long` in the tool result. A different problem arises when the model named in the tool's `model` field is not available, which yields `model_not_found`. Advisor failures that have no more specific code are labeled `unavailable`. These values sit in the `error_code` field of an `advisor_tool_result_error`, which goes to the executor model while the Messages API request itself still succeeds.